A financial modeler hands over a multi-tab workbook, and the colleague drawing the sales charts asks which tabs to open. Task 4 (Chart Generation) of the initiating-coverage skill in Anthropic's anthropics/financial-services repository names two tabs of the Task 2 financial model for this purpose.

chart_02 Revenue Growth reads the Revenue row of the Income Statement tab. The two breakdown charts come from the Revenue Model tab: chart_03 Revenue by Product uses its product breakdown, and chart_04 Revenue by Geography uses its geography breakdown.

All three are required, and chart_03 and chart_04 are also among the four mandatory charts that the skill calls non-negotiable. chart_03 is drawn as a stacked area chart and chart_04 as a stacked bar chart. The Task 4 checklist has the colleague confirm that both breakdowns are available before starting.